A postdoctoral researcher drafting his first trial protocol wonders which kinds of measurements he might be forgetting when he describes how benefit will be judged.

The clinical-trial-protocol skill in the anthropics/healthcare GitHub repository includes an FDA clinical protocol template with a list he can check. Section 8.1, Efficacy Assessments, may list and describe the following, as applicable:

- Physical examination, such as height and weight, organ systems, or motor or vision assessment
- Radiographic or other imaging assessments
- Biological specimen collection and laboratory evaluations
- Special assays or procedures, such as immunology assays, pharmacokinetic studies, flow cytometry assays, microarray or DNA sequencing
- Questionnaires or other instruments for patient-reported outcomes, such as a daily diary
- Procedures completed during the study as part of regular standard of clinical care

Because the list applies only as applicable, he includes the categories his trial uses. He had omitted the symptom diary and adds it.